**How does `ant apply` notice drift?**

*Suppose someone edits a Claude API resource outside our repo. Is the `hash` in the lockfile what catches that?*

No, `hash` covers the other direction. In `claude-lock.json`, the lockfile written by `ant apply` (`ant` CLI 1.30.0 or later), `hash` is a fingerprint of what the command last sent. A later run uses it to spot that a file has been edited.

Changes made outside the files are found by a separate check that depends on the resource kind. For an agent or a skill, `ant apply` compares the version it recorded against the current version. For every other kind of resource, it compares the `updated_at` timestamp that it saved in the `stamp` field.